**Q: If a partner asks me where the list of elements in a /claim-chart spreadsheet came from, how do I show them?**

Open the `_elements` sheet. The /claim-chart skill, in the litigation-legal plugin of Anthropic's claude-for-legal repository, includes this sheet in its spreadsheet to document the origin of the elements being charted. That origin can be a pattern jury instruction (for example CACI No. X, NYPJI §Y, or a federal circuit pattern charge), a statute with its cite, a Restatement section, or a parse of the patent claim itself. According to the skill, this sheet "is what makes the chart auditable," since a reader can see where the elements came from.